Credentials and the port number for the example Zoom chatbot are kept in environment variables. The client ID and client secret go in `ZOOM_CLIENT_ID` and `ZOOM_CLIENT_SECRET`, the account ID in `ZOOM_ACCOUNT_ID`, and the webhook secret token in `ZOOM_VERIFICATION_TOKEN`. The bot's JID, its address-style identifier, is set alongside the port like this:

```bash
ZOOM_BOT_JID=v1abc123xyz@xmpp.zoom.us
PORT=4000
```

All six belong to the `.env` file created in Step 3 of "Chatbot Setup - Complete Working Example," part of the partner-built Zoom plugin for Claude in anthropics/knowledge-work-plugins.